# Troubleshooting: a SCIM group's custom role has no effect on Claude Enterprise

**Symptom.** A group synced from your identity provider (IdP) through SCIM is assigned to a custom role in your Claude Enterprise organization, yet a member's access doesn't reflect that role.

**Cause 1: the member's role isn't "Custom."** Custom role permissions apply only to members whose role is "Custom" in Organization settings > Members. SCIM connects to role-based capabilities through two mechanisms, and they can disagree. Group sync pulls IdP groups into Claude so they can be assigned to custom roles. IdP group-to-role mapping sets the built-in role a member gets when provisioned. If the group is mapped to User but assigned to a custom role, the custom role does nothing and the member gets User permissions. Map the group to "Custom" in the role mappings table at Organization settings > Organization and access. If your organization hasn't already enabled group mappings, don't enable them during role setup, because members can lose access to the organization; change roles to "Custom" in bulk on the Members page instead.

**Cause 2: no sync has run yet.** Adding someone to an IdP group grants that group's custom role on the next sync, and removing them revokes it on the next sync.

**Cause 3: the change is still spreading.** Role changes may take up to 15 minutes to take effect, and the member may need a browser refresh.

**Confirm the fix.** Open the "⋮" menu on the member's row in Organization settings > Members and choose "View effective role." The modal covers capabilities, admin permissions, and connectors across all roles, and "Granted by" names each item's role.